**Deciding whether to take AI Fluency for Scientists (beta)**

AI Fluency for Scientists is a Claude Academy course, currently in beta. It is a structured program that teaches scientists to approach their work in an AI-fluent way. The questions below help determine whether it fits.

*Is this your field?* The intended learners are working scientists in the life sciences, whether they work at the bench, computationally or in clinical research. Prior experience with AI is not required.

*Do you have the time?* The course has 40 lessons and takes about 3 hours in total. A single lesson runs from 2 to 7 minutes. Most lessons are hands-on exercises carried out in Claude.

*Do you need a credential?* The course awards no completion badge, so it does not suit someone whose main goal is a badge.

*Do you want these skills?* By the end, a learner should be able to do three things:

- Get help analyzing sensitive data without sharing that data.
- Ask for answers that can be checked, with the code, assumptions and sources shown.
- Hand off an entire workflow and test whether the result deserves trust.

*Do you want something usable afterward?* Learners build three things during the course. The first is a workspace where Claude already knows their research, so they stop explaining it. The second is an agent that finds new papers in their field and reports every week. The third is a five-task benchmark that shows whether a new model is better at their own work.